`computer` is off limits as another tool's name whenever a Claude API request declares `computer_toolset_20260801`, and `browser` is off limits alongside `browser_toolset_20260801`. Either clash returns an `invalid_request_error`, as does listing the same client toolset twice. One entry of each toolset in the same `tools` array is valid:

```json
[
  { "type": "computer_toolset_20260801" },
  { "type": "browser_toolset_20260801" }
]
```